**Months of production logs and not one `server_timeout`. Are we just lucky?**

More likely your requests aren't eligible for it. The Claude Messages API returns the `server_timeout` stop reason only when a request enables Resumable Messages, the beta under which a single turn can span several requests. Without that beta, the value never appears.

Should you adopt the beta, plan two paths for it. The response is truncated either way, with only complete blocks in `content`, and `stop_details.resumption.type` picks the path. For `available`, resume the turn using the token in that object. For every other type, you're in the Resumable Messages troubleshooting case called "The response has no token," so follow that guidance and don't attempt the token-based resume.